# Decision guide: setting up a request in unified Claude

In the unified Claude experience, chat and Claude Cowork share one conversation, so you no longer choose between them before you begin. The experience is on Pro, Max, and Ultra plans (web, desktop, and mobile) and on Team and Enterprise plans where **Chat and Cowork unified** is turned on. A few questions are still worth settling before you type.

**Do you need a file or executed code at the end?**
If so, start a regular conversation. Incognito chats continue to work in the unified experience, but inside one Claude can neither create files nor run code. A request for a spreadsheet, a presentation, or a calculation done by running code doesn't belong in an incognito chat. A question that needs only a written reply is fine there.

**Is a quick answer enough?**
Ask for just that when it is. Compared with a short question, a longer task generally takes more of your plan's usage when it involves web searches, running code, or making files. Reserve the full research report for the times you'll use it.

**Does your plan for the task depend on Add from GitHub?**
Rework that step, because **Add from GitHub** isn't supported in the unified experience.

**Were you going to go back and fork the conversation to try a second approach?**
You can't branch from an earlier point in a unified conversation. What you can do is stop Claude or redirect it while it's working, so watch a long task and correct its direction as it goes.